Merely having a ruleset on a branch doesn't make that branch protected in the eyes of a pull request review. One way to qualify is to require a pull request before merging with one or more required approvals; on a non-default branch, approvals must additionally be dismissed on a new push, or the last push must need approval. The other way is to enable **Restrict updates**. Claude Code's Code Review checks for one of these before treating a ruleset as protection for reading `REVIEW.md`.